"Generated without the Learning Commons KG. Standard text, prerequisite grounding, and misconceptions reflect general best practice." A teacher plan ending with that footer was produced while the Learning Commons Knowledge Graph (KG) was unavailable in the conversation. In that situation Claude is directed to rely on its best knowledge and is barred from making up citations to the graph. Both the footer and the prohibition come from Step 2 of k12-lesson-differentiation, an Anthropic skill that adapts existing K-12 lessons into tiers.